**Q: Once the Claude API has compacted my computer use session on the server, I assume I can keep sending my messages list as usual and nothing bad happens. Correct?**

That assumption causes two problems. Server-side compaction (beta) replaces the pre-compaction content on the API's side, but your local messages array still holds the full history. Anthropic's May 13, 2026 computer and browser use article warns that resending that history on every later turn means paying for tokens the server no longer needs. It also warns about rolling-buffer pruners, which swap older screenshots for placeholders. Such a pruner would be working on a different message slice than the server actually sees, and that can break the cache-stable prefix, the unchanged start of the conversation that prompt caching relies on. Anthropic's fix is to truncate locally to match the server.